A yoga studio owner, Leila, tracks class bookings in a scheduling app. She wants those bookings in her business overview, but the app isn't among the tools she sees named for it.

Her overview comes from business-pulse, the skill in Anthropic's small-business plugin that builds a one-page snapshot from connectors, which are links to outside tools. The skill calls its named connectors "the tested paths, not a wall." When an owner wants it to use a tool that isn't connected or listed, it tells Claude to offer another skill, `build-connector`.

Leila would say which app she wants included, and Claude would offer `build-connector`. Once the connection exists, her app joins business-pulse like any other optional connector. It also falls under the same approval gates as the listed tools.